**Q: I know a top-level Claude Code session can run in a git worktree. Can subagents be isolated the same way? How?**

Yes, Claude Code subagents can run in isolated worktrees too. Add `isolation: worktree` to the frontmatter of the agent's definition file, the block of settings between the `---` lines:

```
# .claude/agents/worktree-worker.md
---
name: worktree-worker
model: haiku
isolation: worktree
---
```

This example defines a subagent named `worktree-worker` with `model: haiku`, and the `isolation: worktree` line is what places it in an isolated worktree. The setup is especially powerful for large batched changes, such as a migration divided among many parallel agents.